**Q: Example JSON for the contents of a .txt file as an MCP resource?**

The type you want is `TextResourceContents` from the Model Context Protocol (MCP) schema version 2026-07-28. For a text file it looks like this:

```json
{
  "uri": "file:///example.txt",
  "mimeType": "text/plain",
  "text": "Resource content"
}
```

Here `uri` identifies the resource and `text` carries the file's contents; both are required. The `mimeType` value `text/plain` is optional and is given when the type is known. Notice that the object has no `type` key. This shape suits only items that can be represented as text; binary files use `BlobResourceContents` with a base64-encoded `blob` field.